**Q: About to build a plugin for my team in Claude Cowork. Anything to check first?**

Check the Directory, which you reach through Customize → Plugins. Your organization's admin may have already published plugins for your organization, so look there before you build anything yourself. A plugin is a package of skills, plus the connectors and subagents they depend on, built around a job. Customize → Plugins is also where you browse the plugins Anthropic publishes for common roles such as finance, legal and sales. If your workflow fits none of the existing plugins, you can build your own by working with Cowork.